When a computer use request starts failing with a 400 after a switch to Claude Opus 5.6, the error text points to the cause. On the Claude API it opens with `'claude-opus-5-6' does not support tool types:` and names the type that was refused. That type is a computer use version older than the toolset, for example `computer_20251124` or `computer_20250124`. All such earlier versions are rejected by this model, which supports computer use through `computer_toolset_20260801`.